**Q: I added `deniedModels` to our project settings and Claude Code still runs the model I blocked. What did I miss?**

Location, most likely. `deniedModels` and its companion key `availableModelsMatch`, which both hold back specific model versions, must be set in managed settings. Anywhere else, including project settings, Claude Code ignores them and shows a warning.

Check the version too. Both keys require Claude Code v2.1.283 or later, and earlier versions ignore them, so a user on an older build isn't affected by your block even after you move it to managed settings. To close that gap, also set `requiredMinimumVersion`, which keeps those earlier versions from starting.